Chidi's operations agent spent several minutes reasoning about a routine repository push while an urgent incident waited behind it. His code handles everything in one line, first come, first served, and he wonders whether the MCP server should be reordering things for him.

Under the MCP Events extension (SEP-3415, created 2026-10-05), this is solved on the client side, as the protocol has no flow control of its own. When several events arrive while the LLM is busy, the client SDK can prioritize them by event type, severity or recency. Chidi's symptom is head-of-line blocking, where an event that is slow to process delays the ones after it. The SDK can keep a queue per subscription, one for pushes and one for incidents in his case, and let the agent framework process events concurrently or by priority.